**Troubleshooting: a Claude Code shortcut does something unexpected**

These entries assume Claude Code's default keybindings. Each names the action behind the key, in `namespace:action` form.

**Ctrl+Enter acts like Enter.** Ctrl+Enter is one of two keys for `chat:sendNow`, which sends your queued messages and your draft right away. A terminal that does not report extended keys passes Ctrl+Enter along as plain Enter. Use Ctrl+X Ctrl+S, the binding that works in any terminal. Confirm the version as well, because the action requires v2.1.275 or later. Two other outcomes are normal: with nothing running the key just submits the draft, and in shell mode it only queues the command.

**Ctrl+L left my text in place.** That is the intended result, despite the action's name. `chat:clearInput` forces a full screen redraw and preserves both the input and the conversation. `chat:clearScreen`, bound to Cmd+K, does the same thing as `chat:clearInput`.

**Ctrl+T does not show my background tasks.** Ctrl+T runs `app:toggleTodos` in the `Global` context, which applies everywhere in the app. It shows or hides Claude's to-do checklist. The background-task view is a different screen, reached with `/tasks`.

**Ctrl+V does not paste an image on Windows.** The `chat:imagePaste` action pastes an image from the clipboard, and its default key depends on the platform. It is Ctrl+V in general and Alt+V on Windows and WSL. On WSL both shortcuts are bound by default, so either one triggers the action there.